**Copying a label from a similar product**

A developer building a recipe app on Claude finds a competitor that looks almost the same and plans to describe her product the way the competitor's would be described. Claude Platform classifies offerings built on Claude as either promptable or non-promptable, and resemblance to another product doesn't settle which one applies.

Anthropic's example classifications describe typical versions of each product, and hers might work differently. She should list what her end customers, the people using her app, can actually do and what they get back, then classify from that list. Small product decisions can change the answer. A support assistant limited to help content that declines everything else is non-promptable, for instance, while one that will also write code or an essay for end customers is promptable.